`Calendars.ReadWrite` is the permission that the four calendar write tools in Claude's Microsoft 365 connector require for work or school accounts. `outlook_create_event` creates a calendar event, `outlook_update_event` updates an existing event, and `outlook_delete_event` deletes one. `outlook_respond_to_event` answers an invitation by accepting, declining, or tentatively accepting it. These tools are exposed when the organization enables the connector's write tools.